**Q: `server/discover` and the MCP Server Card look redundant to me. I assume one is supposed to replace the other?**

Neither is meant to replace the other in SEP-2575 ("Make MCP Stateless," created 2025-06-18, Final). The proposal acknowledges the overlap and retains both discovery mechanisms on purpose, because they have different strengths. The `server/discover` RPC gives the Model Context Protocol a unified RPC interface that behaves consistently over HTTP and STDIO transports. The Server Card, proposed in SEP-2127, is a `.well-known/mcp.json` document aimed at HTTP, where it benefits from needing no auth and from being cacheable and indexable. SEP-2575 adds that the two should be aligned on content where applicable. That describes the design as accepted; the current MCP specification holds the up-to-date requirements.